Two kinds of wine lists feed a sommelier training app. Distributors publish their catalogs as PDFs on public web pages, and the app's own tasting syllabus was uploaded earlier through the Claude Files API. The Java developer would rather not turn either one into a base64 string.

Neither needs embedding. In the Claude Java SDK, `DocumentBlockParam` is the block that represents a document, and its builder can refer to content that lives elsewhere. A PDF at a web address uses `UrlPdfSource`. A Files API document uses the `.fileSource(id)` shortcut with the file's ID.

```java
DocumentBlockParam catalog = DocumentBlockParam.builder()
    .source(UrlPdfSource.builder().url("https://...").build())
    .build();

DocumentBlockParam syllabus = DocumentBlockParam.builder()
    .fileSource(id)
    .build();
```

Either block is then wrapped in `ContentBlockParam.ofDocument(...)` and added to the user message. `Base64PdfSource` remains the choice when the app holds encoded PDF data.